**What to write for each file that a tool returns**

Nadia's sales-reporting service keeps exports under paths like `exports/2026/q3-orders`. She's adding downloads to her Claude connector and planned to pass that path along as the file's name.

In the experimental MCP File Uploads and Downloads extension (expect breaking changes), each returned file has a download target, an object in the `downloads` array under `_meta["io.modelcontextprotocol/files"]` of the tool's `complete` result:

```json
{
  "name": "q3-orders.csv",
  "mimeType": "text/csv",
  "size": 20971520,
  "digest": {
    "algorithm": "sha-256",
    "value": "Oc8Nw8lkNGMsrnY87ttPsxM_LQMU2sEeeLbd6zmwGmI"
  },
  "url": "https://download.example.com/d/01JD3V9P4Q?sig=...",
  "credentials": "omit"
}
```

Her path breaks both naming rules: `name` needs an extension, and it must contain no folders. So `q3-orders.csv` is right. Claude can shorten or change the name, so the file that her user ends up with may be named differently. The `digest` is included when the server has the file's SHA-256.